# How to confirm an scVI setup before going further

The Bio-Research plugin in Anthropic's GitHub repository anthropics/knowledge-work-plugins includes an scvi-tools skill, and its data preparation reference describes how to check that an AnnData object is ready. AnnData is the data object that scvi-tools models work from, and `setup_anndata()` is the function that registers its data for a model.

**1. Make sure the three required parts exist.** The reference lists them as follows:

- raw integer counts, held in `adata.X` or in `adata.layers["counts"]`, where a sparse matrix is acceptable;
- `adata.obs`, a DataFrame of cell metadata;
- `adata.var`, a DataFrame of gene metadata.

**2. Register the data.** A basic call points scVI at the layer with raw counts:

```python
scvi.model.SCVI.setup_anndata(
    adata,
    layer="counts"  # Specify layer with raw counts
)
```

**3. Look at what was registered.** The reference shows two entries in `adata.uns` that can be printed to view registered data, `_scvi_manager_uuid` and `_scvi_adata_minify_type`:

```python
# View registered data
print(adata.uns['_scvi_manager_uuid'])
print(adata.uns['_scvi_adata_minify_type'])
```

**4. Ask scVI for its view of the setup.** For an scVI model, the check is a single call on the model class, with the AnnData object as its argument:

```python
# For scVI
scvi.model.SCVI.view_anndata_setup(adata)
```

Step 1 concerns what the object itself contains, while steps 3 and 4 inspect the registration that `setup_anndata()` made in step 2.